**How to set up CLAUDE.md for a serious Claude Code project, following Twilio's Michael Carpenter**

CLAUDE.md is the file of project instructions that Claude Code loads into context every session. Michael Carpenter, the Twilio Director of Product who built the Feature Factory development pipeline with Claude Code, calls it the most powerful tool for that reason: every instruction in it applies everywhere, automatically. These steps come from his advice to people starting their first serious project.

**1. Treat the file as a constitution.** Carpenter says CLAUDE.md is the project's constitution, not a README. Write it as if onboarding a brilliant colleague who forgets everything between sessions. In his words, "Every instruction that isn't in CLAUDE.md is an instruction that will be forgotten tomorrow."

**2. Add collaboration guidelines early.** On day four of his project, he wrote this into CLAUDE.md:

```
We are collaborators working together on technical problems. Communication should be direct, professional, and collegial. It's encouraged to push back with evidence when you disagree.
```

The text was never revised, and Carpenter said it turned out to be the most important instruction in the entire project.

**3. Capture knowledge with little effort.** Document what burns you and automate what you forget. Build the flywheel that collects those lessons before you need it, and keep it lower-friction than the discipline it replaces.

**4. Widen autonomy gradually.** Carpenter's phrase is "graduate trust with evidence, not hope." Start supervised and increase autonomy one step at a time, with evidence at every stage of the path from "approve everything" to "run headless."